When someone runs Claude Code in a remote session and also locally on the same date, the usage is reported in separate records, because the `is_remote` values differ. A difference in `terminal_type`, `customer_type` or `subscription_type` has the same effect, with one record for each combination of the four. Code that assumes one row per person per day would therefore miscount. The Claude Code Analytics API calls this actor-level data, an actor being either a user or an API key.